After previewing the animated onboarding walkthrough that Claude made for her, a product marketer named Hannah has feedback. The second scene goes by too fast to read, and there are a few small things she would like to tweak with her own hands.

Claude Motion, the beta feature on Team and Enterprise plans that produced the animation, supports both styles of working. The first is to ask Claude for changes in the chat, with requests such as "Slow down the second scene" or "Change the Q3 number to 18%." The second is to adjust the animation directly in the editor.

Hannah sends the request about the second scene through the chat and handles the remaining tweaks in the editor. Since a Motion animation is code, changing one detail such as timing leaves the other parts as they were.